Claude Code mods ship inside plugins. Because they are delivered that way, Anthropic says, a user's existing plugin controls apply to them. A mod is a small TypeScript function that hooks into something Claude Code does, such as calling a tool or asking for permission, and runs before, after, or instead of it.